A computational biologist on a pathology project is weighing a model-based processing job on the group's images. He wants to see which models are on offer, get an estimate for the job, and check on its status. He asks whether Claude has tools for any of that.

The Concentriq LS plugin for Claude, listed in the Claude marketplace on claude.com, has four embeddings tools:

```
estimate_embeddings_job
get_embeddings_job_status
get_image_embedding_details
list_embeddings_models
```

By name, list_embeddings_models matches his question about models, estimate_embeddings_job matches the estimate, and get_embeddings_job_status matches the status check. The fourth, get_image_embedding_details, refers to an image's embedding details. The plugin's listing states that it respects existing Concentriq permissions, so Claude only works with images he already has access to.